A technical writer at a tooling company is drafting internal guidance on how the team's servers should ask users for extra input during a tool call. She found a polished design document from early 2026 and plans to copy its rules into the style guide as binding requirements.

The document is SEP-2322, "Multi Round-Trip Requests" (MRTR), a Standards Track proposal for the Model Context Protocol (MCP), created on 2026-02-03. Its status is Final. It is kept as a historical record of the design as it was accepted, so changes made to the protocol after finalization do not appear in it. She can cite SEP-2322 to explain why the design exists, but the requirements in her guide should come from the current MCP specification and its changelog, which are authoritative.